Planning next quarter's work, the engineering manager of a stargazing-forecast app asks which maintenance item has a fixed deadline. One does. The app's agent runs on Claude Managed Agents, which is in beta with the header `managed-agents-2026-04-01`, and code in its `limited` cloud sandbox calls the Claude API directly.

The Claude API rejects some calls from these sandboxes. Before December 14, 2026, it still accepts many of the calls documented as failing from limited sandboxes, so a script that succeeds today may still be affected. The team should move those calls before that date.

The work has six steps: find the keys and the code that uses them, check which organization owns each key, list the calls to move, move them out, remove other organizations' keys, and repeat the search. Access tokens and other Claude credentials belong in the audit, since they can also fail on the listed calls.